**Updating an onboarding page written in July 2026**

Ibrahim keeps an internal wiki page on following Model Context Protocol (MCP) authorization work. Written in July 2026, it lists several Discord channels, and new colleagues say it no longer matches what they see.

The MCP Authorization Interest Group's charter changed after he wrote it. The initial charter dated from 2026-06-02. On 2026-08-17 the group was re-chartered as the single venue and channel for authorization work. That re-charter made the calls agenda-driven, brought SEP feedback into scope, and folded in both the `#auth-wg-*` channels and the Enterprise-Managed Authorization IG. A further change on 2026-11-10 made the charter's SEP sponsorship statements defer to the SEP guidelines. Ibrahim should replace his channel list with `#auth-ig` and point readers to the SEP guidelines for sponsorship.